**Who judges the summaries: a model or a lawyer?**

Asking legal experts to assess every summary from a Claude API pipeline costs a lot of money and time once volumes grow. Their assessment is therefore often limited to a handful of outputs, serving as a validation check ahead of production. A language model, Claude for instance, can also act as judge by applying a customizable scoring rubric with criteria like coherence, completeness and accuracy. The expert route is called human evaluation, and the rubric route is LLM-based grading.